**A crossword-clue generator with an unclear cost target**

A puzzle publisher generates crossword clues through the Claude API with Claude Opus 5.6. The editor wonders whether the model deliberates more than simple clues deserve, and the developer has been adding "don't overthink" lines to the prompt.

The setting to reach for is effort, the main control over how much Claude Opus 5.6 thinks. It is set through `output_config.effort` and defaults to `medium`, which is the place to begin:

```json
{"output_config": {"effort": "medium"}}
```

From there, the developer runs a sample of real clue requests at several levels, `low` among them, and records quality, tokens and cost per task for each. Results from Claude Opus 5.5 don't settle the choice, because a given level produces a different amount of thinking on Claude Opus 5.6.